Messages with nothing in them kept showing up in the saved chats of a math tutoring app. The freelancer who wrote it in Python, using Claude on Amazon Bedrock, noticed that they appeared after easy questions such as "What is 1+1?". His code ran its tool step after every reply and appended whatever came out.

The cause is that Claude needs no tool for such a question, so there are no tool results to add, and code that always processes them puts an empty message into the conversation history. The fix is to check the stop reason, which tells why Claude stopped generating, before touching any tools. In his loop, `result` is the dictionary returned by his own `chat` function, and `run_tools` and `add_user_message` are also his helpers:

```python
if result["stop_reason"] != "tool_use":
    break

tool_result_parts = run_tools(result["parts"])
add_user_message(messages, tool_result_parts)
```